Before rolling out a Claude Desktop update, Kwame remembers that several engineers signed in to gcloud on a shared Linux server months ago for unrelated work. His organization runs Claude Desktop on third-party (3P) with gcloud sign-in as its credential kind, and the server is allowed for SSH remote sessions, in which Claude Code runs on the server.

Those old logins matter. Starting with Claude Desktop 20.12914.0, Claude Code on a Linux or macOS host can sign in with AWS or Google credentials kept there. Where the configured kind uses such a sign-in, new sessions use credentials that were on a host before the update as they are.

Kwame has two ways to prevent this. He can keep the server off `sshHostAllowlist`, the managed configuration key that lists the hosts users may connect to. Or he can have a launcher start Claude Code on that server.